Two coding sessions in a data-pipeline assistant handle similar tickets, yet one costs far more than the other. The logs show that the expensive session kept handing pieces of work to helper agents.

Those helpers are subagents, and they can account for a large part of what a Claude Fable 5.2 session costs. How much Claude Fable 5.2 delegates isn't fixed. It depends on the tasks and on the harness, meaning the code and prompts that run the model. In an agentic coding product whose prompts invite delegation, Claude Fable 5.2 delegates readily.

The developer should track subagent usage as its own cost line, then reread the prompts for wording that encourages handing work off. Replacing an open invitation with stated expectations, such as which kinds of ticket justify a subagent, tells the model when delegation is wanted.